**Q: New to AWS here. To call Claude through Bedrock, do I begin by setting up authentication and creating a client?**

Those steps come later. Two setup steps go first: install and configure the AWS CLI (the AWS command-line tool), and install an SDK for accessing Bedrock. Authentication and client creation follow. This order comes from the Claude Cookbook RAG guide of July 2, 2024, written for older Claude 3 models. With the CLI configured, this command lists the Claude models available in a region:

```
aws bedrock list-foundation-models --region=<region> --by-provider anthropic --query "modelSummaries[*].modelId"
```

Replace `<region>` with the region you want, such as `us-west-2`.